**The default co-author trailer on Claude Code commits**

*If I configure nothing, what exactly does Claude Code append to a commit? And whose name shows up when a subagent commits?*

With `attribution.commit` unset, Claude Code adds this trailer:

```
Co-Authored-By: <name> <noreply@anthropic.com>
```

Here `<name>` is the model name, such as `Claude Sonnet 5`. When a subagent makes the commit, the trailer names the subagent's model, so a subagent running on a different model from the main session shows its own model in the trailer.

Two fallbacks exist. Claude Code writes `Claude` alone for a Claude model whose exact version it can't confirm, and `Claude Code` for a model ID it can't match to any Claude model. Setting `attribution.commit` to your own string replaces the trailer, and an empty string hides it.